**Q: I wrote internal notes for fixing 403s on flagged message reads on Claude Platform. Can our Google Cloud team reuse them as is?**

No, the remedy differs by platform. For a Safety Cases API message read (a request to read a flagged message) that returns 403 on Claude Models on Google Cloud (Anthropic managed), the team should compare its setup with each step in "Get access." Claude Platform on AWS follows that same advice.

Your notes for Claude Platform cover other things: sending an access token for flagged messages that has the `flagged_messages:read` scope and whose user or service account has the admin role, unsetting `ANTHROPIC_API_KEY` and `ANTHROPIC_AUTH_TOKEN` if they hold other credentials, and sending from an allowed address if the organization has an IP allowlist.